**Q: We wanted Claude Opus 5.6 advising our coding agent, but our org doesn't meet its data retention requirement. Is there a substitute, or do we need to rethink the main model too?**

Switch the advisor to Claude Opus 5.5 and keep your main model. In the advisor tool (beta), the executor does the task and the advisor supplies strategic guidance. Opus 5.6 is a Covered Model, so it needs 30-day retention unless your organization qualifies for zero data retention with it. Opus 5.5 isn't covered, and it advises the same executors.

On the Messages API, the change is the `model` field in the tool definition:

```json
{"type": "advisor_20260301", "model": "claude-opus-5-5"}
```

The snippet shows only the type and model fields.